"It dies a few seconds after launch, so I shortened the restart delay," a junior administrator at a research lab tells her colleague. The machine that should run their Claude Code cloud sessions still never stays up.

What she describes is a failed start of a runner, the process that executes cloud sessions inside the lab's network in a Claude Code self-hosted environment (public beta on Team and Enterprise plans). In a failed start, the runner can't start with the configuration or host it was given. It exits seconds after it starts, and it exits the same way on every restart.

Restarting it faster doesn't help. Someone needs to read the runner's output and fix the cause. She should look for the line printed just before the exit, which contains `[runner:fatal]` for most causes and begins with `error:` for some.